# Decision guide: where state belongs in a Zoom App with breakout rooms

A Zoom App that runs in breakout rooms has two identifiers to key data on: `meetingUUID` for the current room and `parentUUID` for the original meeting. The breakout room guide in the Zoom plugin, a partner-built Claude plugin in anthropics/knowledge-work-plugins, shows how its examples use each.

**Does the data concern one room only?** Room discussion notes are the guide's example. Key such data by the room:

```javascript
const roomState = await loadState(`room:${meetingUUID}`);
```

The app obtains that UUID with `const { meetingUUID } = await zoomSdk.getMeetingUUID()`. In the plugin's example, the handler for `onBreakoutRoomChange`, the event for moves between rooms, repeats the `getMeetingUUID()` call to learn the new room and then re-initializes room-specific state for it.

**Should every room see the same data?** A meeting agenda visible in all rooms is the guide's case of global state. Key it by the parent meeting:

```javascript
const globalState = await loadState(`meeting:${parentUUID}`);
```

In both lines, `loadState` is the helper that the example calls with a key, and `parentUUID` is computed as `context.parentUUID || meetingUUID`, with `context` taken from `zoomSdk.getMeetingContext()`.

**Is a combined view of all rooms needed?** Aggregate on the backend. The plugin's cross-room sync example defines a GET route, `/api/meeting/:parentUUID/state`, that finds all rooms sharing the given `parentUUID`. It runs `reduce` over them, starting from an empty object, and each step returns `{ ...acc, ...room.state }`, so the rooms' state objects are merged into a single object.